**Sequence of the Claude for Manufacturing time interview**

The onboarding skill of the Claude for Manufacturing plugin, found in the anthropics/claude-plugins-official repository, settles time questions in three stages. Its `time-config.md` file ranks cross-system timestamp alignment and shift-boundary definition as the plugin's highest-risk correctness issues, and this interview is the sole place they are established.

**First, clocks.** Part 1 instructs Claude to go through each data source in the export folder and each live connector, asking concretely rather than once for the plant. Systems differ in how they record time, and plant staff will not have considered it. Two answers are recorded for each: the timezone of its timestamps, and whether those timestamps carry their zone or are bare.

**Second, shifts and days.** Part 2 asks each site for its shift pattern with actual clock start times, the start of its production day, the day to which a midnight-crossing shift belongs, and what counts as planned production time. Multi-site plants are asked per site, with no silent carry-over; `config-profile.md` covers inheritance.

**Third, the offset self-check.** Part 3, the stated point of the interview, tests these declarations against data. One event recorded in two systems is found, both timestamps are converted to one zone using the Part 1 declarations, the two are compared against the systems' recording granularity, and the skew is reported even when zero. Agreement is recorded as checked, with the date. When no shared event exists, the configuration is marked unverified and placed on the gaps list.

**Finally, recording.** Results go into the `## Plant context` source clock table and the site blocks, per `config-profile.md`.